**How many ways are there to run Claude in Microsoft Foundry?**

Two. One is called "hosted on Azure" and the other "hosted on Anthropic." The Anthropic-hosted option was previously called the Foundry Preview, so anyone who knows that older name is looking at the same option under a new one. The Azure-hosted option runs Claude in the customer's Azure environment, with Azure authentication, billing, governance and a US data zone. The Anthropic-hosted option is the one that carries the full set of API features and models not yet available on Azure.